An engineering role that spans code review, deployment workflows, and incident response might accumulate more Skills than one call can hold. The application could send each type of task its own set of Skills, or the team could merge narrow Skills into broader ones. Both approaches address the same constraint on Agent Skills: a Claude API request supports a maximum of 20.